**Two quick ones on Claude Managed Agents: do session updates kick in immediately, and which event shows what a session has cost so far?**

Updates are not immediate. In Claude Managed Agents (beta), changes from a session update request apply on the next turn. The platform emits `session.updated` when the request changed at least one field, and the event includes only the fields that changed, not the whole session.

For cost, read `session.usage`. Each one is a snapshot of the session's cumulative usage and tracked list cost, which means that it carries running totals for the session. If the session has a budget, the event carries the budget as well.